A travel-planning startup writes its backend in TypeScript and launches a fresh container for every agent conversation. The team needs the container's program to do one job and to shut down properly when told to stop.

In Claude Managed Agents self-hosted sandboxes (beta), where tools run on infrastructure you control, that program is a per-session entrypoint built on the SDK's `EnvironmentWorker`. Its `handleItem()` method services a single work item that a poller has already claimed. The worker installs no signal handlers, so the entrypoint connects them to the `signal` option. With `client` as the SDK client and `controller` as an abort controller:

```typescript
process.once("SIGTERM", () => controller.abort());
process.once("SIGINT", () => controller.abort());

await new EnvironmentWorker({ client, workdir: "/workspace", signal: controller.signal }).handleItem();
```

Either signal calls `controller.abort()`, cancelling the worker. A cancelled worker still uploads changed memory-store files, such as the traveler's preferences, and removes the memory directories.